A marketer is handed an engineer's draft announcement that describes files and formats. She suspects readers won't see why they should try the company's new workflow package for Claude.

Anthropic's "The Complete Guide to Building Skills for Claude" says that how a skill is described, in a README, documentation or marketing, determines whether users understand its value and actually try it. Its advice is to focus on outcomes, not features.

The good example: "The ProjectHub skill enables teams to set up complete project workspaces in seconds — including pages, databases, and templates — instead of spending 30 minutes on manual setup."

The bad example: "The ProjectHub skill is a folder containing YAML frontmatter and Markdown instructions that calls our MCP server tools."

She rewrites the draft around what users accomplish and the time they save.